Finding a file, previewing the document inline and then asking questions about it can all happen within one Claude conversation. Extracting insights from the content is part of the same workflow. Anthropic described these steps on January 26, 2026 for one of its interactive connectors, the in-chat tools built on MCP Apps, namely the one for Box.